**Webhooks, streams and reconnects with async tools**

Webhooks are not a dependable way to discover tool calls in a Claude Managed Agents (beta) session that uses async tools, the mode in which the agent keeps working during its tool calls. The session stays `running` while other work continues, so a webhook for a call might never come. A client keeps an event stream open, or lists the events of `running` sessions too. On reconnecting, it can't skip earlier events: calls the agent made during the client's absence still need answers.